Up to 1 year is how long permission to use a person's health records lasts when they connect those records to Claude. The limit applies twice: once to HealthEx retrieving records on the person's behalf, and once to Claude reaching the data in conversations that use the HealthEx MCP server. Nobody has to wait out the year, because consent can be withdrawn and the connector disconnected whenever the user chooses. Both authorizations are granted while setting up the HealthEx connector, offered to US users on Pro, Max, and Ultra.